Before an investment committee meeting, a senior partner asks Hana to pull whatever their research provider has published on a company under review. Hana works in Claude and wants to know which of the provider's functions are for finding material and which are for pulling it up, so she can ignore those about events.

The BWG Global Research plugin has four search and retrieval tools. Two carry "search" in their names: `bwg_search_documents` and `bwg_search_shared_custom_library`. The other two carry "fetch": `fetch` and `fetch_shared_custom_library`. One tool in each pair refers to a shared custom library. BWG's Claude Marketplace listing invites users to "Search our Library" and describes the content as its proprietary primary research, with access based on subscription entitlements. The plugin's remaining five tools concern event registration and the forward schedule.